Nadia's Rust web server receives event notifications as incoming HTTP requests. She has the request body and headers in hand and was about to write her own signature check and parser.

The Anthropic Rust SDK has a beta client for webhooks, `client.beta().webhooks()`. Its four methods have no API endpoint listed, and they take the payload and headers directly instead of a params type:

```rust
client.beta().webhooks().verify(payload, headers)            // BetaWebhookEvent
client.beta().webhooks().unwrap(payload, headers)            // BetaWebhookEvent
client.beta().webhooks().verify_signature(payload, headers)  // ()
client.beta().webhooks().parse_unverified(payload)           // BetaWebhookEvent
```

Three of them, `verify`, `unwrap` and `parse_unverified`, return a `BetaWebhookEvent`. `verify_signature` returns `()`, so it yields no event to work with. `parse_unverified` is the only method that takes no headers. Since Nadia has both inputs and wants a checked event, `verify(payload, headers)` matches her handler.